**Import history** is the list under **Settings > Import & export** in Claude Desktop (Claude for Government) where you remove imports. Click **Remove** next to a single import, or **Remove all** to remove every import listed. A dialog shows how many conversations and projects will be deleted before you confirm. Removal cannot be undone, and it also deletes any imported conversation that you have continued since, along with the new messages you added to it.